**Feeding a chart into a Kustomize workflow**

A city bike-repair network keeps all of its Kubernetes manifests in Kustomize and never installs Helm releases. Its developer has edited `values.yaml` for the Claude Enterprise MCP tunnel and needs YAML that the pipeline can deploy.

`helm template` produces it. Run from the directory that holds `values.yaml`, with the chart version and digest that were verified, it renders the chart to a file:

```bash
helm template mcp-tunnel \
  oci://us-docker.pkg.dev/anthropic-public-registry/charts/tunnel:<chart-version>@<chart-digest> \
  -n mcp-tunnel \
  -f values.yaml > rendered.yaml
```

The output is then deployed with Kustomize, or directly:

```bash
kubectl apply -f rendered.yaml
```

Afterward the developer runs `kubectl -n mcp-tunnel rollout status deployment/mcp-tunnel` and lists the pods to confirm that only new, Ready ones remain. An install with another install name uses that name in place of `mcp-tunnel`.